**Tracking admin changes to organization discoverability**

An admin can turn organization discoverability on, turn it off, or edit its settings, and the Claude Compliance API activity feed gives each action its own type. Turning it on produces `org_discoverability_enabled`, turning it off produces `org_discoverability_disabled`, and editing the settings produces `org_discoverability_settings_updated`. A filter on one type misses the other two. For example, the following request lists only the times an admin turned discoverability off:

```
GET /v1/compliance/activities?activity_types[]=org_discoverability_disabled
```